**Making a screen reader announce a figure**

For a screen reader to announce a math figure's title and description, the `<svg>` gets `role="img"` and an `aria-labelledby` value listing the ids of both elements. With a `<title id="i1-t">` and a `<desc id="i1-d">`, the attributes are:

```html
role="img" aria-labelledby="i1-t i1-d"
```

The student handout and the teacher guide carry exactly the same markup. A related rule covers the item prompt, or stem: if only the figure shows a property that the answer turns on, the prompt must also name it. These conventions come from the `k12-check-for-understanding` skill in Anthropic's anthropics/k12-teacher-skills repository.